# Decision Guide: Which `match` Field Fits a Federation Rule Condition?

An Anthropic federation rule binds an external OIDC identity to Anthropic, and its `match` block lists the conditions that the verified JWT (JSON Web Token) must satisfy for the rule to apply. The Anthropic Terraform provider (public beta) shows the block as read-only in its `anthropic_federation_rule` data source. There are four fields, and all populated ones must pass, so each added field is an added requirement.

**Is the condition about the `sub` claim?** That is the job of `subject_prefix`. Despite its name, the field compares exactly unless its value ends with `*`, which turns it into a prefix match. The documented example, `repo:my-org/my-repo:ref:refs/heads/main`, has no trailing `*` and is an exact match.

**Is it about the `aud` claim?** `audience` matches `aud` exactly, or any element of it when the claim is an array. Leaving the field out does not remove the check, because the JWT's `aud` must then equal Anthropic's expected audience for the issuer. Setting `audience` overrides that default.

**Is it a fixed string in a top-level claim?** `claims` is a map of `{claim: value}` pairs, each compared exactly. It handles only claims whose values are strings.

**Is the claim a non-string value, or is the logic beyond the structural fields?** `condition` covers both cases with a CEL (Common Expression Language) expression over claims. Three limits apply to it:

- The expression must evaluate to a boolean.
- The only variable that it may reference is `claims`.
- A constant-true expression, such as `true`, is rejected with a 400 error.